To test a greeting-card verse generator, its developer spins up a tiny local web server that imitates Claude's replies, and keeping that fake in shape has become a chore.

The Anthropic Rust SDK (beta) ships a mock client for this job: `anthropic::transport::mock::MockHttpClient`. It requires the `test-util` Cargo feature, turned on with `cargo add anthropic --features test-util`. A test creates the mock, queues a reply with `push_message()`, and obtains a client from `api.client()`. Calls on that client return the queued reply.

```rust
let api = MockHttpClient::new();
api.push_message(Message::mock("Hi!"));

let params = MessageCreateParams::builder()
    .model(Model::ClaudeOpus5_6)
    .max_tokens(1024)
    .messages([MessageParam::user("Write a short greeting")])
    .build();
let message = api.client().messages().create(params).await?;

assert_eq!(message.text(), "Hi!");
```

`Message::mock()` builds the canned message, so the test knows exactly which text its code will receive.